Most of the benefit of Claude API prompt caching comes for free once stable content renders before volatile content. Take a request that begins with a random ID and then has a breakpoint on its system prompt and another on its latest turn. Both breakpoints follow the ID, so both are invalidated on each call, and a third would meet the same result. Reordering the prompt solves the problem, whereas no amount of `cache_control` markers does.